Whole-host blocking is the preferred form of block entry in a Claude Tag Bundle whenever it is possible. Leaving out `ports`, `methods` and `path_patterns` gives a block entry every port, method and path, as in this `POST /domains` body for the Claude Tag API (beta, Claude Enterprise only):

```json
{
  "match": {"hosts": ["api.example.com"]},
  "action": {"type": "block"}
}
```

Narrower blocks are less dependable, because the service might offer the same action through another method or path. They also make Agent Proxy decrypt requests to the rest of the host, which can break some tools.